Interrupting a Claude Managed Agents (beta) session with async tools can end a script that has a long MCP call open. Anthropic's server then closes the call with an error result and asks the MCP server to cancel it. A long call that requests input meets the same fate, because a session has no way to supply that input. Despite the request, the MCP server might finish the work. Calls of this kind are MCP Tasks.